Cases, patents, reexaminations, parties, attorneys, firms and judges each appear in a tool name in one Claude marketplace connector: `get_case`, `get_patent`, `get_reexam`, `get_party`, `get_attorney`, `get_firm` and `get_judge`. Alongside them sit `find`, `get_ptab_institution_statistics` and `get_reexam_statistics`. These ten tools are part of the larger tool set of the Ex Parte connector, which serves Ex Parte Enterprise users.